**Working alongside Claude in Claude Cowork**

Working alongside Claude is one of two ways to use Claude Cowork, the product for delegating complete, multi-step work to Claude. It is the option to choose when the user wants to provide input on a task. The alternative is letting tasks run on a schedule, which suits times when the user is focused on other priorities instead of contributing to the work.